To have one self-hosted sandbox worker serve both the built-in toolset and tools you wrote yourself in Claude Managed Agents (beta), hand them over together through a factory on the worker. The factory is called `tools`, except in Go, which names it `ToolsFunc`. It belongs to `EnvironmentWorker`, a worker that three SDKs provide: Go, Python and TypeScript. The other SDKs don't have it.